Build commands, the layout of a monorepo, and a team's conventions are facts that Claude should have available at every point in a Claude Code session. Anthropic's article on steering Claude Code, published June 18, 2026, assigns this kind of always-needed information to one place, the CLAUDE.md file. The same article contrasts such standing facts with procedures, like a deployment runbook, which it sends to skills because a skill's body loads only when invoked.